**What automatic caching stores on each turn**

Automatic caching on the Messages API, enabled by a top-level `cache_control` field in `messages.create()`, puts the cache marker at the end of every request. In a conversation, that end is the user's newest message, so the API caches all content up to and including it. On the following request, the earlier turns come out of the cache and only the new ones are written in. From the second turn on, a request is therefore split into older messages that are read and newer messages that are written.